**Q: Lovable isn't only for developers, is it? I thought non-engineers were building apps with it too.**

Correct. Anthropic's November 3, 2025 article "Building AI agents for startups" said Lovable lets both non-engineers and developers build production-ready web applications through natural conversation with Claude, 20x faster than traditional coding. By Anthropic's account, Lovable reached $40M ARR (annual recurring revenue) in under six months. It served over one million monthly active users, who created everything from SaaS products to internal tools without writing code.